Maren coaches a small rowing crew on weekdays and cycles long distances on weekends. She logs every ride, and by the end of a season she has months of records she never looks at again. She already uses Claude for planning sessions and wonders whether it can work with her ride history too.

The Claude marketplace on claude.com has a listing for this. It is called Strava, and its description reads "Analyze, summarize, and explore your Strava data". Those three verbs match what Maren wants: a way to dig into the numbers, get them condensed, and look around in them.

To set it up, she opens the Strava listing at claude.com/marketplace/plugins/strava and follows the link labeled "Add to Claude", which opens in a new tab. That link is how the listing gets added to Claude.